**Do I have to write my own retry loop for 429s when using Claude fast mode?**

Not for the basic case. The Anthropic SDKs retry `429` errors on fast mode requests (those sent with `speed: "fast"`) automatically, up to two times by default. Ahead of each new attempt, the SDK pauses for the delay given in the response's `retry-after` header.

Those pauses tend to be brief. Fast mode rate limits replenish tokens continuously, so the `retry-after` value is typically short, and the request goes through once capacity is available. If two retries is the wrong number for you, it can be changed; in the Python SDK the setting is `max_retries`.